**If I can't edit history, what do I use?**

*OK, so past turns are off limits with Claude Fable 5.1. I still need reminders, changing instructions, and trimming. Options?*

The Claude API has a replacement for each need:

- **Per-turn reminders:** append a turn-scoped system message. This is in beta and needs the header `mid-conversation-system-clear-at-2026-08-21`. The API clears earlier copies once a later user message exists, so leave them in the array unchanged.
- **New instructions or tools:** send a mid-conversation system message, and keep `system` and `tools` as they were.
- **Trimming:** let server-side compaction or context editing handle it.

A reminder in Python looks like this:

```python
messages.append(
    {
        "role": "system",
        "content": "Cite the file path for each change.",
        "clear_at": "next_user_message",
    }
)
```